Your federation rule is what the setup component of an MCP tunnel (research preview on Claude Platform) uses to reach the Tunnels API. The component, either a Helm Job or the Compose `setup` service, exchanges an OIDC JWT through that rule. Two conditions apply to the rule beyond the exchange itself: its scope must include `workspace:manage_tunnels`, and its service account must be a member of the tunnel's workspace. When either is unmet, the Tunnels API answers `403` even though the exchange succeeded.